**Q: In Claude Managed Agents (Python, beta), I assume an interrupt cancels any custom tool that's waiting on approval. So my basic streaming loop won't execute it, right?**

That assumption is wrong for the basic loop, meaning one `client.beta.sessions.events.stream(session.id)` loop that branches on `evaluated_permission`. When an interrupt closes a call before the tool has started, that loop runs the tool anyway. A typical case is an interrupt that arrives while a person is still deciding. The `ask` branch looks like this:

```python
approved = approved_by_user(event.name, event.input)
# send user.tool_confirmation
if approved:
    text = call_tool(event.name, event.input)
```

Both functions are ones you write, and `call_tool` runs on approval even though the call has been closed in the meantime. The async reference custom tool loop handles this situation.